**Creating a Grafana alert rule over HTTP**

A new Grafana-managed alert rule is described in one JSON body. It carries a `title`, a `folderUID` and a `ruleGroup`, along with a `condition` and a `data` array whose items each hold `refId`, `relativeTimeRange`, `datasourceUid` and `model`. The remaining fields are `noDataState`, `execErrState`, `for`, `keepFiringFor`, `labels` and `annotations`. As documented by the grafana-api skill in Anthropic's claude-tag-plugins repository, that body goes to the provisioning endpoint:

```
POST /api/v1/provisioning/alert-rules
Authorization: Bearer ${GRAFANA_TOKEN}
Content-Type: application/json
```